Claude Desktop, Anthropic's standalone app for working with Claude, became available on Linux in beta, as Anthropic announced in a changelog entry dated June 30, 2026. The Linux release puts three things in one app: chat, Claude Cowork, and Claude Code. The entry was titled "Claude Desktop is now available on Linux" and named Ubuntu and Debian as the distributions that the beta supports.